**Q: Which function syntax does Netlify Skills use?**

The Netlify Skills plugin for Claude Code teaches what its marketplace listing calls the modern function syntax for Netlify. It begins like this:

```js
export default async (req, context)
```

The function is the default export, it is async, and it takes two parameters named `req` and `context`.

This syntax is one of the practical details that the plugin's skill references cover. The listing also says the plugin emphasizes current Netlify conventions, among them v2 functions and `Netlify.env.get()` for environment variables. One of its example prompts for this area is "Create a serverless function that handles POST requests at /api/submit".